Compile errors on newer Claude Managed Agents names point to an old SDK. In Anthropic's road trip planner quickstart (`managed-agents/roadtrip-planner`), `tsc` can fail on `event_deltas`, which requests live previews on the session event stream, on `injection_location`, which sets where a vault credential goes in a request, or on the import of `lib/sessions/accumulate`. According to the quickstart's debugging guide, the installed package was released before the 2026-07-01 Managed Agents update. The package to upgrade is `@anthropic-ai/sdk`.